**Q: Is fast mode ZDR eligible on the Claude API, or only standard speed?**

Fast mode is eligible for zero data retention (ZDR). The speed setting has no bearing on it: ZDR applies to a request running at fast speed just as it applies to one at standard speed.

That follows from how fast mode is built. A request with `speed: "fast"` goes to the same Messages API endpoint as any other and is simply served with faster inference, producing up to 2.5x more output tokens per second on supported models. One caveat remains: restrictions apply to Covered Models. Check whether the model you intend to use falls under those restrictions rather than assuming that fast mode's eligibility settles the question for every model.